**Get Environment on Claude Platform on AWS**

Claude Platform on AWS serves the beta Get Environment endpoint at a regional host, `aws-external-anthropic.$AWS_REGION.api.aws`, and the example request is signed with AWS SigV4. In curl, `--aws-sigv4` names the region and service, `--user` passes the access key ID and secret access key, and two headers supply the session token and workspace ID.

```bash
curl https://aws-external-anthropic.$AWS_REGION.api.aws/v1/environments/$ENVIRONMENT_ID \
    -H 'anthropic-version: 2026-10-21' \
    -H 'anthropic-beta: managed-agents-2026-04-01' \
    --aws-sigv4 "aws:amz:$AWS_REGION:aws-external-anthropic" \
    --user "$AWS_ACCESS_KEY_ID:$AWS_SECRET_ACCESS_KEY" \
    -H "x-amz-security-token: $AWS_SESSION_TOKEN" \
    -H "anthropic-workspace-id: $ANTHROPIC_AWS_WORKSPACE_ID"
```